**Assembling tool use JSON from a Claude API stream**

When Claude uses a tool during a streamed response, the JSON for the tool use block does not reach the client in one piece. It comes as a series of partial strings that must be joined before they form a complete value. Those fragments travel in `content_block_delta` events, and the signal to parse the whole is `content_block_stop`. Either the SDK helpers or Pydantic can do the parsing. This was the expected answer to one test question in the Claude Cookbook's July 2, 2024 guide to Retrieval Augmented Generation.